Verification can happen before a proposed change is ever opened as a pull request. Anthropic named two tools for doing so: checks Claude can run, and a review of the diff (the changed lines of code) carried out with fresh context. How to verify work at this early point was announced as one of the subjects of Anthropic's November 18, 2026 webinar "How the Claude Code team does code review."